**`query()` with a custom tool server (TypeScript Claude Agent SDK)**

`query()` takes one object containing `prompt` and `options`, and it yields messages that are consumed with `for await`. Inside `options`, `mcpServers` registers the in-process MCP server that holds your custom tools, and `allowedTools` pre-approves tools by name. Here `converterServer` is the value returned by `createSdkMcpServer`.

```typescript
import { query } from "@anthropic-ai/claude-agent-sdk";

const prompt = "Convert 100 kilometers to miles.";
for await (const message of query({
  prompt,
  options: {
    mcpServers: { converter: converterServer },
    allowedTools: ["mcp__converter__convert_units"]
  }
})) {
  console.log(message);
}
```